**How long can we keep running on Claude Opus 5.5?**

*We have a production service on `claude-opus-5-5` and I saw it marked legacy. My manager wants a date for the roadmap. Could it disappear next month?*

The retirement commitment for Claude Opus 5.5 is "not sooner than September 22, 2027", one year after its release on September 22, 2026. Read that as the earliest possible retirement day, not as a scheduled shutdown date. The legacy label doesn't mean the model is gone: its status is "Active (legacy)", and it remains available. For a roadmap, September 22, 2027 is the date through which to plan your move, and Claude Opus 5.6, the current Opus model, is the suggested migration target.